Eduardo Goldberg sells industrial pumps and has kept his business trips in TripIt for years. Lately he wants more than a tidy list of bookings: he would like to talk a trip through, look for options, and plan with the colleague who travels with him.

Tineo describes itself as a TripIt alternative in its Claude marketplace listing. By Tineo's own account, it combines travel organization with three further things: conversational planning, travel search and collaboration. In practice that means Eduardo can tell Claude or the Tineo assistant what he wants to add or change, use Claude to search flights, hotels and restaurants once Tineo is connected, and share the itinerary with his colleague. A Tineo account is required, and changes update the Tineo itinerary without booking, cancelling or changing reservations with providers.